Where an MCP (Model Context Protocol) server runs decides which Claude products can use it. Running on a single person's computer, it is available to Claude Code or the Claude desktop app but out of reach for chat on a phone or on the web; that setup is a local MCP server. Reaching web and phone chat in the Claude app requires hosting on the internet, a bit more initial effort, and that setup is a remote MCP server.